**I'm new to managing our Claude Enterprise account. The Organization settings menu only shows a few headings. Where are the actual pages, and does this new layout give people pages they didn't have?**

Those headings are section names, such as Organization, Spend, and People. Select one, and its pages appear. That is how the new menu works on both Team and Enterprise plans.

As for access, the regrouping opens up nothing extra. Each person sees only the pages that were available to them before the menu changed, since permissions stay the same. A page that someone didn't have in the old menu won't turn up for them in the new one.